A medical writer has to draft a briefing that touches on regulatory requirements, and her reviewer will ask for a reference behind each statement. She would rather type her questions as ordinary sentences than build searches, but an answer without support is of no use to her.

The Cortellis Regulatory MCP, Insira's connector listed in the Claude marketplace as Cortellis Regulatory Intelligence, is described as doing both things. According to its listing, it enables natural language questions and provides "accurate, referenced answers supported by authoritative regulatory sources". Natural language here means that she asks in everyday wording, and referenced means that the answers come with references.

The connector links Claude to Insira's global regulatory content, which the listing calls human-curated. The accuracy of the answers is the listing's claim.